Pausing a screen share does not end the viewer's canvas subscription in the Zoom Video SDK, as the Zoom plugin's example for Windows describes it. An app can leave the subscription in place and, if it wants, display a "Share Paused" overlay while the pause lasts. The plugin's `ScreenShareManager` class makes no unsubscribe call for this case, which arrives in `onUserShareStatusChanged` as `ZoomVideoSDKShareStatus_Pause`:

```cpp
case ZoomVideoSDKShareStatus_Pause:
    HandleSharePause(pShareAction, pUser);
    break;
```